A research nurse at a clinic with many non-English speakers asks who is allowed to walk patients through joining a study, when that talk must happen, and how plain it must be.

Section 10.1, Informed Consent Process, in the clinical-trial-protocol skill from Anthropic's anthropics/life-sciences repository answers each point. The principal investigator (PI) or a qualified trained designee obtains consent, and does so before any study-specific procedures. The language is the participant's native language, at an 8th grade reading level, without jargon.

The process includes a verbal explanation and a written informed consent form (ICF). Participants get time to review, at least 24 hours if possible, and their questions are answered. The person obtaining consent emphasizes that participation is voluntary and that participants have the right to withdraw. The nurse could take on this role as a qualified, trained designee.